Vocal Remover, the MegaScenes plugin that splits songs into an instrumental and vocals or into six stems, has the developer tier "Verified" in the Claude marketplace. The marketplace explains the tier in these words: "Verified plugins come from developers whose identity Anthropic has verified." The label therefore concerns who the developer is, in this case MegaScenes.